Henrik builds internal developer tooling and is reviewing what Claude Code's built-in tools allow. He has two questions. Once a session has moved into a separate git working copy, is there a tool for leaving it? And can a single delegated task run on a different model from the usual one?

Claude Code 2.1.72 answered yes to both. It added the `ExitWorktree` tool, which leaves a session that was entered with `EnterWorktree`. A worktree is a separate working copy of a git repository, and the two tools form a pair for going in and coming out.

The release also restored the `model` parameter on the Agent tool, the tool that spawns agents. The parameter provides per-invocation model overrides, meaning the model can be chosen for one particular call of the Agent tool.